A developer at a customer support startup turned on prompt caching weeks ago, yet few of his requests actually hit the cache. He has read through his code twice and cannot see what he is missing.

Anywhere the claude-api skill is available, he can ask Claude directly:

"Improve my cache hit rate."

The claude-api skill is Anthropic's package of knowledge for writing Claude API code, and part of what it captures is when to apply prompt caching. Given that request, the skill applies prompt caching rules, which Anthropic says many developers miss. The condition matters: he needs to be working in a tool that has the skill, such as Claude Code, Warp, or a JetBrains IDE.